**Inference hooks file timeout and max size: ranges? Can I set them before enabling Check files?**

Yes, both values sit under **Check files** and are editable while that switch is off. File checks are a beta part of Inference hooks for Claude Enterprise.

**File verdict timeout (ms)** takes 1 to 10,000ms and defaults to 10,000ms. The clock covers the whole exchange with your AI security server, including transmitting the file frame, and a slower verdict counts as an unreachable server.

**Largest file size (MB)** takes whole numbers from 1 to 30 and defaults to 30, so you can lower it but never go above 30. One MB here is 1,048,576 bytes. Click **Save changes** or press Enter to store either edit.